Structural calculations in a deck-building advisor span many turns, and each answer leans on load assumptions that Claude reasoned through earlier. The product also routes short questions to an older, cheaper Claude model. Occasionally those short answers contradict the earlier assumptions.

Preserved thinking explains why. A thinking block's signature names the model that produced it, and a model unable to read that producer's blocks triggers `model_binding_mismatch`, with the block dropped.

The developer has two choices. Pinning the conversation to the model that produced its thinking avoids the mismatch: store the model ID when the chat starts and reuse it on every turn. Alternatively, keep routing and accept that turns handled by the older model run without the newer model's reasoning. For load calculations pinning suits the product, while a casual FAQ bot might accept the loss.